Three values make up the `status` field of a spend limit increase request in the Claude Enterprise Spend Limits API: `pending`, `approved` and `denied`. The first marks a request still waiting for an admin. Each member can hold at most one of those at a time, so an open request blocks the member from filing another. The other two values are terminal, which means a request that reaches `approved` or `denied` stays there.